**Looping over Claude's messages while tools run automatically**

To have requested tools executed without writing the dispatch code, while still seeing each reply, a Python program can iterate over a runner object. Each pass of the `for` loop receives a fresh `BetaMessage` from one API call. The object is a `BetaToolRunner`, and the Anthropic Python SDK creates it through `client.beta.messages.tool_runner()`, which takes tools defined with `@beta_tool()`, such as the `sum` function below.

```python
runner = client.beta.messages.tool_runner(
    model="claude-sonnet-5-6",
    max_tokens=1024,
    tools=[sum],
    messages=[{"role": "user", "content": "What is 9 + 10?"}],
)
for message in runner:
    print(message)
```